A developer at a bike-rental company wants her Claude Managed Agents support agent to keep notes between conversations. She types `client.beta.memory_stores.create(...)` in Python and finds that the client has no such attribute. Her first idea is to hand-write HTTP requests and set the headers herself.

An upgrade is the real fix. When `client.beta.memory_stores` is missing, the SDK has to be updated to the latest release. Memory stores, which are workspace-scoped collections of text documents that persist across sessions, are in public beta under the `agent-memory-2026-07-22` beta header. The SDK sets that header automatically on all `client.beta.memory_stores.*` calls, so after upgrading she passes no header at all:

```python
store = client.beta.memory_stores.create(
    name="Rental Support Notes",
    description="Recurring rental problems and how they were solved.",
)
```